**"Be Highly Specific" and user-specific templates**

"Be Highly Specific" is the first guideline given to the agent in the Actions Specification (v2) of the Claude Agent SDK email-agent demo. Actions, the operations a user runs with one click, should fit the user's actual workflow. A good action reads "Send payment reminder to ACME Corp for Invoice #2024-001 (15 days overdue, $5,000)", and a bad one reads "Send email". The rule extends to templates, the definitions from which actions are created. Each template is tailored to the user's workflows, vendors, teams and processes, so `send_payment_reminder_acme` is the right kind of ID and `send_email` is not.